`request completed` and `relay authenticated` carry different weight as evidence about a Claude Enterprise MCP tunnel. The first appears in the proxy's log (`mcp-proxy`): when its `request_host` is the connector's hostname and its `status` is `200` or `202` at the time of a test tool call, the tunnel works. The second appears in the `tunnel-client` log and shows only that Anthropic accepted the connect token. It proves neither a current connection nor a correct domain and certificate. Research preview tunnels need release 3.0.0 or later for these checks.